The `unrestricted` networking mode of a Claude Managed Agents (beta) environment gives full egress to the whole sandbox, not only to the web tools `web_search` and `web_fetch`. It is the other option beside `limited` networking, for jobs whose sites cannot be listed in advance in `allowed_hosts`. Secrets and sensitive files must stay out of a sandbox that runs this way. Anyone setting up the environment for a user should offer the mode with that warning and leave the choice to the user.